Diego's integration environment stays up all afternoon when Claude starts it on his laptop, yet the same background process gets cut off in his team's build pipeline. He suspects a broken runner.

The runner is probably fine. Claude Code puts a time limit on background Bash and PowerShell commands in sessions that run unattended, such as a run with the `-p` flag, an Agent SDK application, a CI job, or a cloud session. His pipeline is a CI job, so the limit applies there. A local session that a person works in from a terminal, the desktop app, or the VS Code extension places no time limit on background commands, which explains what Diego sees on his laptop. For the pipeline, he needs to plan around the limit or raise it with Claude Code's timeout environment variables.